Two pages of narrative, then up to three pages of charts and tables, then a required appendix of data sources: that is the layout for a 4-5 page single-company earnings preview in HTML. Pages 1-2 carry the written argument and pages 3-5 carry the figures, and the two parts should be kept closely tied together. This structure is laid down by earnings-preview-single, a skill in the S&P Global partner plugin that is published in the anthropics/financial-services repository on GitHub.